`asyncio.gather` lets Claude's Python run several tool calls in parallel during programmatic tool calling, the Claude API feature where code in a code execution container invokes your tools. It works because any tool that allows a code execution caller appears to that code as an async function, which the code awaits with top-level `await`.

```python
west, east = await asyncio.gather(
    query_database({"sql": "<sql>"}),
    query_database({"sql": "<sql>"}),
)
```